**Will streaming make my Claude API requests finish faster?**

*I turned on streaming expecting lower total latency, but the job takes about as long. Did I do something wrong?*

Probably not. Streaming and the thinking-display setting on the Claude API are latency levers, but they mostly change how long the wait feels, more than how long it really is. Streaming delivers output as it is produced, and thinking display controls what appears while the model reasons before answering. Both work on the part of the wait that a person sees. If your target is total task time, look at other levers, such as changes to the agent loop or to the number of output tokens, or tradeoffs like fast mode, effort and model choice.